An admin screen for a comic-book subscription service lists the assistant's runs, and the developer wants a "View trace" link on each row. The team's API key lives in a workspace of its own.

With Claude Managed Agents in the Java SDK, the object returned by `client.beta().sessions().create(...)` exposes the session ID through `session.id()`. Appending that ID to a fixed prefix yields the trace URL:

```java
String trace = "https://platform.claude.com/workspaces/default/agents/sessions/" + session.id();
```

The `default` segment is correct for an API key in the Default workspace. This team's key is elsewhere, so the developer replaces `default` with that workspace's ID, reading it from configuration, and saves `session.id()` alongside each row so the link can be rebuilt whenever the screen loads.